A code-review agent on the Claude API always starts by reading the diff and listing the changed files. The application knows this in advance, so it can run both tools itself and place their output in the first user turn, before Claude is called at all. This technique is prefetching, and it applies when the opening tool calls are predictable. Its price is extra input tokens carried by each of the remaining calls.